The owner of a small machine shop has no live links between her systems and any outside tool. What she does have is a folder where spreadsheets are exported on a schedule. She assumes that rules her out.

With Anthropic's Claude for Manufacturing plugin, it mostly does not. Eleven of the plugin's twelve atomic skills work with no connectors, meaning no live links to systems such as an ERP. The plugin's README calls scheduled exports "the designed path, not a fallback", and a folder of CSVs runs those eleven skills. Connectors make the data fresher and are not mandatory for them.

The exception is `design-space-explore`, which generates CAD variants and therefore needs a live CAD connection. To begin, she says "set us up", and the `onboarding` skill finds the folder her exports land in and confirms what each file is.